# Worked example: a macOS configuration profile for Claude Desktop

An administrator on a Team plan manages Macs with Jamf Pro; Kandji or Microsoft Intune would also serve as the mobile device management (MDM) tool. The profile targets the preference domain `com.anthropic.claudefordesktop` and can be sent to machines or user groups without user intervention.

**Goal 1: accept two organizations.** `forceLoginOrgUUID` (default null) makes login fail for accounts outside the listed organizations. An array accepts either one without pre-selecting, while a lone UUID string would pre-select its organization. The array is written as JSON text inside one string.

**Goal 2: start Claude Code sessions at high effort.** `effortLevel` (string, default null) accepts low, medium, high, xhigh or max, and needs version 1.25927.0 or later. It is reapplied at the start of every session, whatever someone chose in the picker earlier. Cowork sessions are unaffected.

```xml
<key>forceLoginOrgUUID</key>
<string>["<uuid-1>","<uuid-2>"]</string>
<key>effortLevel</key>
<string>high</string>
```

**Goal 3: finish connector sign-ins in the browser.** The administrator sets the Boolean `disableConnectorSignInInApp` to true, adding it by hand because this policy template doesn't list it. At its default of false, Claude Desktop can finish the sign-in in the app, and a misspelled value is treated as true. Version 2.26454.0 or later is required, and the app must be quit and reopened after a change. A sign-in that a local Code session or Cowork task runs for its own MCP server is outside its reach.

**Last check.** All keys in use go into the profile. If a profile holds only app-behavior keys like `disableConnectorSignInInApp`, a user's or bootstrap server's value for another one, such as `disableAutoUpdates`, is ignored.